**Q: Pointed Claude Desktop's SSH remote session at localhost. Got "SSH to this device isn't available." Why?**

Two conditions together cause that error: the SSH host resolves to the device itself, and the `allowedWorkspaceFolders` setting is restricting workspace folders. "The device itself" covers `localhost` and `127.0.0.1`, and also a tunnel or port forward that ends on the device, so reaching your own machine that way produces the same card.

You have two ways forward. Connect to a different host, or use a local session in Claude Desktop. The local option isn't available if the `disableDesktopLocalSessions` setting turns local sessions off, which leaves connecting to a different host.